An interstate moving company's planner has one long customer chat whose early messages were already rewritten. The developer wants it to continue on Claude Opus 5.6 and wonders whether a one-time flag would clear the problem.

One request is not enough. Claude Opus 5.6 requests go through a prefix check: a returned `thinking` block fails when the `system` prompt, `tools`, or messages before it have changed. The Claude API can drop the failing blocks, provided that every remaining request in that conversation carries two changes. The first is the header `anthropic-beta: thinking-binding-controls-2026-08-01`. The second is `block_binding` inside `thinking`, beside any `display` setting:

```json
{
  "thinking": {
    "type": "adaptive",
    "block_binding": { "prefix_mismatch_behavior": "drop_block" }
  }
}
```

Those requests succeed without the dropped reasoning. This is a stopgap, since dropping blocks can raise output tokens.